The infrastructure team at a warehouse inventory vendor swapped in a new outbound proxy. A developer suspects it strips the header that tells Anthropic which warehouse a Claude request is for, and wants a quick experiment.

That header, `anthropic-user-profile-id`, carries a user profile ID identifying one end customer. Because the Claude API rejects a malformed ID, a deliberately bad one works as a probe. Through the proxy, send one request with the ID `not-a-profile`, then the same request with a real `uprof_` ID.

A `400` on the first and success on the second means the API reads the ID on that path. If the first succeeds, the API isn't reading it there. Repeat the pair for every code path. Logging the ID and counting end-customer requests that lack it is useful too, though those logs record what was sent, not what arrived.